**Q: I saw something called Zendesk MCP Bridge in the Claude marketplace. What is it for?**

Zendesk MCP Bridge is a plugin that brings live Zendesk Support workflows into Claude. Its Claude marketplace listing sums up the purpose in one line: "Triage, investigate, update and report on Zendesk tickets." Those four activities cover prioritizing the tickets assigned to you, looking into a ticket's conversation and history, making controlled updates to tickets, and creating support summaries from live ticket data. The plugin works through your existing Zendesk account and permissions. Before you can use it, you need to enroll in the Zendesk Bridge Open EAP, which you do from Zendesk Admin Center > AI > External AI.